**A colleague says she attested, but the API shows null**

*Slightly awkward situation! She's sure she attested one of our controls, and my Compliance API Security posture pull has `"attestation": null` for it. Should I tell her it didn't save?*

The null doesn't support that conclusion. The Security posture response does not show every attestation, so a `null` in `attestation` cannot prove that nobody attested the control.

Start with the control's `status`, the field that gives the reason for its result. While `status` is any of these three values, `attestation` is always `null`:

- `descriptive`
- `not_applicable`
- `not_evaluated`

Other cases exist too in which the response leaves an attestation out. In a report, label a null as "no attestation shown" instead of "never attested".